**I'm an engineer, so I care less about the marketing. Did anyone on micro1's technical side say what Claude was like to build on?**

Yes. Aruj Mahajan, Lead Engineer at micro1, the recruiting company that uses Claude for AI technical interviews, commented on both capability and implementation in Anthropic's case study. On capability, he said Claude "stands out for its general intelligence and ability to truly understand technical queries." On implementation, he said: "The documentation is very well presented, and the prompting guidelines helped us get exactly what we wanted."